**Someone wrote in our wiki that every base64-only platform caps Claude images at 5 MB. Should I trust that?**

The wiki merges two separate limits. For vision requests in the Messages API:

- A **lower total request size** is noted on three platforms: Amazon Bedrock, Amazon Bedrock (bedrock-runtime), and Claude Models on Google Cloud (Google managed). This concerns the whole request, all images included.
- A **5 MB per-image limit**, measured on the base64-encoded image, is noted only for Amazon Bedrock and Amazon Bedrock (bedrock-runtime).

All three platforms are indeed base64-only, which probably caused the mix-up. For the Google managed offering, the stated restrictions are base64 sources and a request size limit lower than the Claude API's. The 5 MB figure isn't among them, so fix the wiki to attach it to Bedrock.